Daniel, a data engineer, tuned two settings in his pipeline-migration role: its effort level and its auto-compaction window. He now runs that role as one of several coordinated Claude sessions and can't tell whether either setting carries over.

The answer depends on display mode and version. In Claude Code's agent teams, a lead session spawns teammates either in-process, viewed from the agent panel, or split-pane, each in its own pane. For an in-process teammate, Claude Code applies the subagent definition's `effort` under the frontmatter effort rules, and applies its `autoCompactWindow` under that field's rules. Applying `autoCompactWindow` requires Claude Code v2.1.296 or later, and a split-pane teammate ignores the field.

To get both settings, Daniel runs the teammate in-process on v2.1.296 or later. Agent teams are experimental, disabled until `CLAUDE_CODE_EXPERIMENTAL_AGENT_TEAMS=1` is set.